**Seeing a whole deck at once**

A student sometimes wants to look over a subject's flashcards, check what the deck contains and edit a card by hand, rather than be quizzed one question at a time. A listing of every card in the subject, organized under its bucket from new through learning and review to mastered, serves that need. In Anthropic's claude-for-legal repository, the law-student plugin's flashcards skill provides this listing through its `--review` flag.